The report that gets run again and again, the format that is always used, the checklist that is followed each time: these are repeated processes, and so is anything a person has grown tired of explaining over and over. A user can jot one down and later build it with Claude into a reusable playbook. In Claude Cowork, such a process makes a good first candidate for a skill.